A legal review Project in Claude should begin with the team's best-documented process. Claude builds its standards guide, the reference document describing the firm's review approach, from the materials it is given, so a thorough playbook and up-to-date templates produce a stronger guide. If the standards exist only as informal tribal knowledge, consider formalizing them first and then having Claude systematize them.